When you have pinned a model version for Claude Code and the `availableModels` setting blocks that same version as the planning model, no switch happens for planning on four platforms: Mantle, Microsoft Foundry, Amazon Bedrock, and Google Cloud's Agent Platform. The model that the session is already running continues to do the work after you enter plan mode.